To search a user's events and tasks, or to see which accounts and calendars exist, Claude needs tools that browse and query calendar data. For events there is `query_events`, for tasks `query_tasks`, and for items generally `query_items`. Accounts and calendars are listed by `list_accounts` and `list_calendars`, while `selected_items` and `open_item` complete the set. All seven tools belong to BusyCal, the Claude marketplace plugin that works through the BusyCal app on a Mac.